In a newsroom's archive project, Claude compiles long timelines from decades of articles. The developer lets the SDK carry paused responses forward without any hand-written loop, and now wants a ceiling on how far a single timeline can run up the bill.

This is Resumable Messages, a beta Claude Platform feature, with the SDK resuming automatically. In that setup, the control for spend is the SDK's limit on resuming requests, so the developer should set it.

Lowering `max_tokens` or `server_timeout_minutes` does not do the same job, because each limits only one request, as does a server tool's `max_uses`. The count of resuming requests matters because the API bills each request of the turn that it serves, and a resuming request is billed for the earlier output that the model sees as input.